**`font-text-*` size and line-height tokens**

The `font-text-*` tokens control text size and line height in an MCP App, an interactive interface inside a Claude conversation, and arrive from the host client as CSS custom properties. `font-text-xs-size` is 12px, `font-text-sm-size` is 14px, `font-text-md-size` is 16px, and `font-text-lg-size` is 20px. Each has a matching line-height token, such as `font-text-md-line-height`, with a value of 1.4 for xs, sm, and md and 1.25 for lg.

```css
.my-app {
  font-size: var(--font-text-md-size);
  line-height: var(--font-text-md-line-height);
}
```